**Q: I'm new to multiagent setups with Claude. What should I tell a worker agent in its system prompt? I assumed it just reuses the orchestrator's.**

In the Claude API orchestration-mode example, where a main loop fans subtasks out to parallel subagents, the workers get a dedicated prompt. The Python version reads:

```python
subagent_system = (
    "You are one agent in a larger parallel fan-out, assigned a single subtask. "
    "Investigate it directly, using bash to check facts rather than guessing, and finish "
    "by calling report_findings exactly once. Return findings, not narration."
)
```

The prompt sets the role (one worker among many, holding one subtask), the method (verify with bash), the output (findings, with no running commentary), and the exit. That exit is a single call to `report_findings`, a custom tool the example defines for delivering a summary and a list of findings.